**Glossary: terms in Anthropic's code migration process**

These entries explain ideas from "How Anthropic runs large-scale code migrations with Claude Code," which Anthropic published on July 16, 2026.

**AI code migration.** A project in which AI agents port a production codebase to a new language or framework. The engineers' job shifts from translating files by hand to writing migration rules and verification loops. Agents then translate, compile, and test until the behavior of the new code matches the original, which Anthropic says compresses multi-year projects into weeks.

**Rule citation.** Reviewers in the process name the rule behind every finding. The practice is meant to leave drift nowhere to hide, since a violation enters the work queue and does not pass as a quiet divergence.

**Edge case.** When an agent runs into one, the fix does not stay local. It is turned into a rule that every subsequent agent follows.

**Judge.** The check that evaluates both the original code and the port. Anthropic builds it in three steps, covered in the next three entries.

**Test categorization.** In the first step, Claude sorts the existing tests into those expressible as external calls and those dependent on internals that won't port.

**Portable assertion.** The second step rewrites external-facing tests so they can run against both codebases. Adversarial agents verify that the rewrite hasn't weakened what the tests assert.

**Judge validation.** The third step tests the judge itself in two directions. It must pass when run against the original code, and it must fail when run against code that has been deliberately broken.